**Q: I released a new version of our plugin with an updated skill and assumed everyone on our self-hosted marketplace gets it automatically. Some people still have the old rules. Why?**

Auto-update is off by default for a marketplace you host, so releasing the version is only half of the job. For a Claude Code skill distributed through a plugin, you release a new version and also have an admin turn on auto-update. Skills stored in the repository work differently. A skill kept at `.claude/skills/<name>/` travels with the code, and engineers get its new version when they pull the repo. Check which of the two routes your skill uses, then either ask an admin about auto-update or ask colleagues to pull.